# Decision guide: which Claude Code commands to run from your phone

Remote Control lets you reach a Claude Code session from a phone or browser while the session runs on another machine. Three slash commands behave differently over that connection, so choose where to type them according to what you need.

**You want a summary of the session.** Send `/recap` from the phone. Remote Control counts as your own input, as do the session's terminal, the Desktop app, the mobile app and claude.ai/code.

**You want a built-in output style.** This works remotely too:

```text
/output-style concise
```

**You want a custom output style.** The mobile app and the web can't select one via Remote Control. Such a turn may not come from the account owner, so `/output-style` lists and selects built-in styles only, and a custom name is answered as though it didn't exist:

```text
Custom output styles can't be selected over Remote Control or from a relayed message. Select one in the session itself, or pick a built-in style here.
```

Two routes remain. Set `outputStyle` in the project's `.claude/settings.local.json`, or type `/output-style <style>` at the session's own terminal if it has one.

**You want the skill usage report.** Go to the machine where the session is running. Over Remote Control, `/skill-doctor` sends no report and answers `Skill usage reports are not available on this connection.` Run `/skill-doctor` in the terminal on that machine, or run this there:

```bash
claude -p "/skill-doctor"
```